**Why a managed computer follows Stable in Claude Desktop**

A user who was on Latest in Claude Desktop and can no longer find the option to choose a channel probably has a device with a policy applied. Once a Team or Enterprise administrator sets even one policy key, the device tracks Stable. Its installed Latest version stays in place until Stable releases something newer. The control that disappears is the Release channel setting.